Every pull request to a board-game rules assistant is supposed to trigger a smoke test that sends one message to the Claude API. The test already runs on the lead developer's laptop, where `curl` picks up a token from her `ant` CLI login. Her plan for the build pipeline is to print that token, paste it into the pipeline's settings, and move on.

For continuous integration (CI), Claude Platform has a different answer: authenticate with Workload Identity Federation rather than with `ant auth login` credentials. On her own machine she can keep sending the output of `ant auth print-credentials --access-token` in the `Authorization` header as a bearer token. That access token can expire, and the command refreshes it when it is expired or near expiry; a pasted copy never goes through the command again. The pipeline's Claude API calls should use Workload Identity Federation.